**Which columns belong in a variant's row?**

*My extra results page for a Claude API eval hillclimb lists only a name and one score per variant. What am I missing?*

Several things. Each variant, meaning each version tried in the hillclimb, gets a row with:

- a one-line summary of the change
- the held-out score, with its interval
- the train score
- the guardrail and cost columns from the hillclimb status table

The best variant is marked. Compute these numbers from the run's files, such as `results.jsonl` and `_state.json` (which records the split and the best variant), and never type one in. Where a cost couldn't be computed, the cell says "not measured", never `$0`.